The Concentriq LS plugin, listed in the Claude marketplace, supplies Claude with five image tools for working with pathology images in Concentriq LS. Viewing images is among the abilities its listing describes. The five tools are:

```
list_images
get_image_metadata
get_image_region
get_associated_image
get_viewer_urls
```

One of them starts with `list_`, and the other four start with `get_`.